**Q: We pin our dependencies, so generic docs don't help much. My understanding is that Context7 lets me point at a particular version, and even a particular library, from the prompt itself. Correct?**

That's correct on both counts. With the Context7 plugin from the Claude marketplace, which provides Upstash's MCP server for documentation lookup, you target a specific version of a library by mentioning that version in your prompt. To name the exact library you want, you can use phrasing like this:

```
use library /supabase/supabase for API and docs
```

Here `/supabase/supabase` identifies the exact library whose API and documentation you want. Both controls are written as part of the prompt text. Context7 pulls its version-specific documentation and code examples directly from source repositories.